`client.messages()` and `client.beta().messages()` are two paths on the Anthropic Java SDK client for the Claude API, and each pairs with its own package. The first is the non-beta path and works with `com.anthropic.models.messages.*`. The second is the beta path, whose types come from `com.anthropic.models.beta.messages.*`.

```java
client.messages();        // com.anthropic.models.messages.*
client.beta().messages(); // com.anthropic.models.beta.messages.*
```